**Q: Adding domains one by one for Claude Tag is getting tedious. Is there a way to just open everything up? And would that expose our internal network?**

There is. Allow-all egress is a domain entry of `*`. It admits requests to any host, but only on the ports that the entry lists. Those requests still go out without credentials, so the wildcard widens where Claude can connect without attaching your stored credentials to those calls.

As for your internal network, an Anthropic-hosted environment keeps private and internal network addresses blocked even when the `*` entry is present, and cloud metadata endpoints stay blocked too. That guarantee is specific to Anthropic-hosted environments. A self-hosted Agent Proxy does connect to private address ranges.